Half-life comes from format, meaning Fc, albumin binding or PEG/polypeptide fusion, and not from sequence; left unmodified, a protein < 30–50 kDa is renally filtered and lasts minutes to hours. Nothing further should appear as a "predicted PK" for a designed binder. The practical questions are which solvent-exposed terminus lies ≥ 15–20 Å from the interface to carry a tag, Fc or albumin binder, whether a Cys-free, unglycosylated design implies E. coli expression, whether Trp/Tyr allow A280 measurement, and how GC%, repeats and homopolymers complicate gene synthesis. Anthropic's binder-gauntlet skill groups these as item B8, format and manufacturability.